**Authentication, CI visibility, and files on the runner**

A job that runs the Claude Code GitHub Action has several needs that map to workflow lines. For Claude to have the repository's files locally, add the `actions/checkout` step. To let it see how CI went on a pull request, grant `actions: read`. The default GitHub App authentication won't work unless the job also has `id-token: write`. In context:

```yaml
permissions:
  contents: write
  pull-requests: write
  issues: write
  id-token: write
  actions: read
steps:
  - uses: actions/checkout@v6
    with:
      fetch-depth: 1
  - uses: anthropics/claude-code-action@v1
    with:
      anthropic_api_key: ${{ secrets.ANTHROPIC_API_KEY }}
```